Tilde paths such as `~/plugins` are not expanded by the Claude Agent SDK when they appear in a plugin's `path` field. A plugin that lives in the home directory therefore needs its path constructed in full before it is passed in the `plugins` option. TypeScript code can get the home directory from `os.homedir()`:

```typescript
import * as os from "node:os";
import * as path from "node:path";

const pluginPath = path.join(os.homedir(), ".claude", "custom-plugins", "shared-plugin");
// { type: "local", path: pluginPath }
```